**Where can a self-hosted Claude Managed Agents server keep file contents? We run everything on one machine and would like to avoid a cloud bucket.**

A single host can use the `directory` backend, which is meant for servers on one host. You choose the location with `files.store.backend` (environment variable `CMA_FILES__STORE__BACKEND`), which accepts four values: `azure`, `gcs`, `s3`, and `directory`.

The three cloud options share a prerequisite: `azure`, `gcs`, and `s3` all need `store.backend: postgres`.

You do have to pick one if you want the Files API. `files.store.backend` has no default, and the Files API stays off until it's set.